# Design note: thinking through organization topology in Claude Enterprise

Organization topology means how many organizations a company runs in Claude Enterprise. This note examines it with the three-step frame that the Claude Academy course "Deploying Claude Enterprise with Confidence" applies to each configuration decision.

## 1 · Your decision

This step states what is being decided in a sentence or two. Topology is part of Structure & Identity, the first of the five rollout decisions, which settles the number of organizations and the groups inside them. It leads the sequence because every other control scopes to the groups defined there.

## 2 · The choices you can make

The second step lays out the options plainly, along with what points toward one over another. For topology, the options concern the count of organizations. The course treats them in Lesson 4, and groups follow in Lesson 5.

## 3 · If you change this later

The final step asks what to consider before reversing the decision, both for the admin and for members. Every decision carries this slot, and where a change is cheap the course says so in a sentence. Topology is not cheap to change. Merging organizations later, or splitting them, means re-provisioning every affected member.

## Related settings

That cost puts topology among four settings that are hard to undo and need extra care in a rollout. The others are domain claiming, group structure, and data retention. Two of the four, topology and group structure, sit inside Structure & Identity.